**Stack limit for Claude Desktop SSH remote session hosts**

The stack limit is part of the memory requirement for hosts of Claude Desktop SSH remote sessions, where a remote server and the Claude Code engine run on a machine reached over SSH. With Claude Desktop 18.57950.2 or later, that limit must be at least 540 KB. The requirement applies to Linux hosts and macOS hosts, and an administrator should check it before users connect.